# Before and after: six Claude Code behaviors that changed

Claude Code, Anthropic's agentic coding tool, altered several existing features between versions 2.1.186 and 2.1.193. The table sets out each change.

| Feature | Version | What changed |
|---|---|---|
| Permission prompts from background subagents | 2.1.186 | They were auto-denied. They now surface in the main session. |
| `/review <pr>` | 2.1.186 | It now uses the same review engine as `/code-review medium`. |
| `/install-github-app` | 2.1.187 | GitHub Actions workflow setup became optional. |
| Sandbox network permission dialog | 2.1.191 | It re-prompted on every connection. Hosts allowed with "Yes" are now remembered for the rest of the session. |
| `/rewind` | 2.1.191 | It can now resume a conversation from before `/clear` was run. |
| Marketplace `renames` maps | 2.1.193 | They are now followed automatically. |

Three rows need more detail. When a background subagent's prompt appears in the main session, the dialog identifies which agent is asking, and Esc denies just that one tool. With the optional setup in `/install-github-app`, a user can install just the GitHub App and skip the workflow and secret steps. When Claude Code follows a `renames` map, it updates the user's settings to the plugin's new name.

The two permission changes work in different directions. The subagent change shows the user prompts that were previously denied automatically. The sandbox change removes repeated prompts for a host that the user has already allowed, and that memory lasts for the rest of the session.